Sometimes a follow-up turn points at a server-held conversation that the Claude Messages API cannot pick up anymore. The fix is to start over from your own records: put the entire history and the new messages into a new create request (`"thread": {"type": "create"}`), restore `system` and `tools`, and use the resulting `id` from then on. In the beta message threads feature, the signal that triggers this replay is a 404 error whose code is `thread_not_found`.